A university IT group wants a repeatable way to confirm that an update to Claude's link to the course catalog came from Anthropic. For a Claude Enterprise MCP tunnel, the tool is cosign 3 or later. `cosign verify` checks each signature, and `cosign verify-attestation --type slsaprovenance1` checks provenance. The group fills in the three digests from the MCP tunnel releases page and runs this in bash:

```bash
(
  set -- \
    --certificate-identity-regexp '^https://github\.com/anthropics/(mcp-gateway|tunnel)/\.github/workflows/publish\.yml@refs/heads/main$' \
    --certificate-oidc-issuer https://token.actions.githubusercontent.com
  for REF in \
    us-docker.pkg.dev/anthropic-public-registry/charts/tunnel@<chart-digest> \
    us-docker.pkg.dev/anthropic-public-registry/images/tunnel-gateway@<gateway-digest> \
    us-docker.pkg.dev/anthropic-public-registry/images/tunnel-client@<client-digest>
  do
    cosign verify "$@" "$REF" > /dev/null &&
      cosign verify-attestation --type slsaprovenance1 "$@" "$REF" > /dev/null &&
      echo "Verified $REF" || exit 1
  done
)
```

The loop covers the Helm chart and both images. It prints one `Verified` line for each artifact that passes both checks and stops at the first failure. Three lines mean that the release can be deployed.